`block.type` identifies the kind of each content block in a Claude API reply read through the Anthropic Python SDK. The object returned by `client.messages.create` keeps these blocks as a list in `message.content`. When `block.type` equals `"text"`, the words Claude wrote are available as `block.text`.

```python
import anthropic

client = anthropic.Anthropic()
message = client.messages.create(
    model="claude-opus-5-6",
    max_tokens=1000,
    messages=[{"role": "user", "content": "What is a heat pump?"}],
)

for block in message.content:
    if block.type == "text":
        print(block.text)
```